Prompts 03 and 04 of the Claude Code Migration Kit, Anthropic's starter kit for large-scale language migrations, check that `.claude/settings.json` exists in the repo being migrated. That file holds the deny rules that block certain commands for agents. If it is missing, both prompts refuse to fan out, meaning they will not spread work across parallel agents. The kit's `templates/settings.README.md` reports that in Run 2 the install was silently skipped, and the deny rules were never active for the entire run.